**Q: Is a Claude Managed Agents run fire-and-forget? I forgot to mention a requirement and the agent is already busy.**

It isn't, and you can still get that requirement in. A session in Claude Managed Agents (beta), meaning the running agent instance doing your task, gives you two controls while it works.

Steering means sending additional user events. Events are the messages between your application and the agent, so your forgotten requirement, such as "also cover the mobile layout," goes in as another user event that guides the agent as it runs.

Interrupting is the second control, and its purpose is to change direction. It fits the case where the current approach is wrong, while a missing detail like yours calls for steering.